A car-parts shop uses Claude to match customer descriptions such as "the squeaky belt near the alternator" to catalog numbers. Its test runner quietly gives every failed case a second try and saves whichever attempt came last, so the results look healthier than the shop's customers would say.

Before hill-climbing (the `/claude-api hillclimb` loop of running an eval, changing the app and running it again), the developer should find out whether the runner retries failed cases. If it does, the next question is which attempt's grade, transcript and token usage end up in the results. The recommended scoring is strict per attempt: a case that passed only on a retry counts as a fail. The exception is a deliberate decision by the person who owns the eval to count such passes. In either case, the retry attempts should still appear in the cost accounting.